Customer discovery, the work of talking to a product's potential users, depends on two things according to Anthropic's "The Founder's Playbook: Building an AI-Native Startup": the quality of the questions and whether they are posed to the right people. The guide calls a precise target profile, covering job titles, company types, team structures, and seniority levels, "infinitely more valuable than a long contact list." Founders then locate those people in communities, events, LinkedIn groups, and Slack workspaces and prioritize outreach by closeness to the problem.